`keyword-difficulty` evaluates ranking feasibility. It is a skill in Keyword Research Skills, Automations.app's plugin in the Claude marketplace, and its listing says it relies on both vendor keyword difficulty and local SERP (search engine results page) evidence. The skill is used to compare attainable topics without mixing provider scales.